**Design note: a release agent on Claude Managed Agents with async tools**

*Goal.* Our release agent triggers deploys that last several minutes, and engineers want to talk to it in the meantime. We plan to use async tools, a beta feature of Claude Managed Agents, and create each release session with `async_tools` set to `{"type": "enabled"}`. The setting applies to one session and is made at creation.

*Scope.* Our lookup agent makes only short tool calls, so its sessions stay without async tools, which is simpler. A separate service runs its own tool loop, and for that service the relevant feature is async tools on the Messages API.

*Tool access.* In these sessions the agent has no direct access to its built-in, MCP, or custom tools. It writes short scripts that call them, which Anthropic's servers run. Our custom deploy tool is called this way, and calls of all three kinds can run while the agent goes on working.

*Time limits.* Every call retains its time limit under async tools. Calls that run as MCP Tasks are the exception. We therefore can't treat a slow custom call as unlimited.

*Risk.* A deploy is a risky step, as a payment would be, and we rely on approvals. Those are the cases where safe use of async tools matters most.

*Stops.* A stop halts the agent, and the budget, a refusal, or many errors can cause one. Scripts are usually left open after a stop, meaning the server hasn't ended them and they have code or calls outstanding. Our runbook must not read a stop as proof that a deploy call has ended.